**Q: I'm on Claude Pro and our company has Enterprise. Surely one of those gets me monthly API credits?**

Neither does. Free, Pro, and Enterprise plans aren't eligible for subscriber API credits. The monthly Claude API credits come with three plan types only. Max includes $100 USD a month, and Ultra includes $200 USD a month. A Team plan receives one pooled amount that depends on its seats and tops out at $500 USD a month. If you move from Pro to Max or Ultra, you can claim the credits after 7 days on the eligible plan by linking a Claude Console organization to it.